The "Common Issues & Troubleshooting Checklist" is the Windows Meeting SDK troubleshooting guide in the partner-built Zoom plugin (`partner-built/zoom-plugin`) of the GitHub repository anthropics/knowledge-work-plugins. It is written for Zoom Meeting SDK v6.7.2.26830. The checklist cautions that SDK versions differ in their required callback methods, their error codes and their API behavior. To see which version is installed, a developer reads `SDK/x64/version.txt` or opens the properties of `sdk.dll` and looks at the Details tab.